Frame, conversation, organization: a verdict server can correlate Anthropic's requests at three levels, each with an opaque value. The organization is given by `tenant_id`, a string or null. The conversation is given by `session_id`, likewise a string or null, which should never be parsed and which Claude Code clients assert on a best-effort basis. The single frame is given by the string `request_id`, matching the `webhook-id` header. All three are fields of the prompt frame that Inference hooks (Claude Enterprise only) send to an AI security server.